A code review of a Compliance API client should flag any branch that tests message text as its main condition, since messages might be reworded even though they are steady enough to copy into a runbook. Message matching has one proper use: telling apart the few responses with the same status and type when no `error.details.error_code` is present. Everywhere else, the values to match are the ones in the API contract, namely the HTTP status code and `error.type`.